**How each SDK ecosystem expresses the Bedrock version limit**

Claude models numbered 4.6 or lower on Amazon Bedrock's `bedrock-runtime` endpoint don't support API version `2026-10-21`. Anthropic's client SDKs are therefore installed for these models at the last major version before it, and each package manager writes that limit in its own syntax.

**Java** applies the limit to a pair of artifacts, `com.anthropic:anthropic-java` and `com.anthropic:anthropic-java-bedrock`. Gradle writes the 2.x line as `2.+`, and Maven writes it as a range:

```xml
<dependency>
    <groupId>com.anthropic</groupId>
    <artifactId>anthropic-java</artifactId>
    <version>[2.0.0,3.0.0)</version>
</dependency>
<dependency>
    <groupId>com.anthropic</groupId>
    <artifactId>anthropic-java-bedrock</artifactId>
    <version>[2.0.0,3.0.0)</version>
</dependency>
```

**C#** names one exact release with `dotnet add package Anthropic.Bedrock --version 0.14.1`. Two conditions come with it. A project that also references the `Anthropic` package holds that package under version 13, and the `AWS_REGION` environment variable has to be set, as this release cannot take the region from the AWS configuration file.

**PHP** uses an upper bound in Composer: `composer require "anthropic-ai/sdk:<1.0" aws/aws-sdk-php`.

**Ruby** puts `gem "anthropic", "~> 1.0"` in the Gemfile, next to `gem "aws-sdk-bedrockruntime"`.

**Rust** has no earlier version to fall back on, since the Anthropic Rust SDK was never released before `2026-10-21`. It is installed with `cargo add anthropic --features bedrock` plus `cargo add tokio --features macros,rt-multi-thread`. To reach models numbered 4.6 or lower, the application gives the client's `anthropic-version` header the value `bedrock-2023-05-31`.